**Filtering Linear issues by their labels**

An issue in Linear can have many labels, so filtering on them uses dedicated keywords. Issues with a label named "bug" are found through `some`, issues with zero labels through `length`, and a condition on all of the labels is expressed as `{ labels: { every: {...} } }`. In its Linear GraphQL API reference, the linear-api skill from claude-tag-plugins names these collection filters and says they are for has-many relations.

```graphql
issues(filter: { labels: { some: { name: { eq: "bug" } } } }) { nodes { id } }
issues(filter: { labels: { length: { eq: 0 } } }) { nodes { id } }
```